The collector at Oluwaseun's university lab accepts traces on its own custom path, and he cannot reconfigure it to use `/v1/traces`, the path that the API normally appends on delivery.

The `anthropic_telemetry_destination` resource of the Anthropic Terraform provider handles this with `traces.endpoint_url`, the full URL of the collector's traces endpoint. The API posts traces to it exactly as given and appends nothing:

```terraform
resource "anthropic_telemetry_destination" "example_telemetry_destination" {
  endpoint_url = "https://gateway.example.com"
  workspaces   = { all = {} }
  traces       = { endpoint_url = "https://gateway.example.com/lab/spans" }
}
```

The URL follows the same rules as the destination's own `endpoint_url`, except that any path is allowed. It must use `https` and a hostname, any port given must be 443, and it can't contain a query string, a fragment, or a username and password. It must have the same scheme, host and port as the destination's `endpoint_url`, and it is at most 2,048 characters.